# Troubleshooting: a Claude Approvals classifier gave no answer

**Symptom.** The **Claude Approvals** check on a GitHub pull request, which reports who still has to approve, has no answer from one of the classifiers that the policy file names, such as `repo/change_risk`.

**Where to look first.** Find Claude's comment on the pull request and open **Classifier results**. It shows the state of every classifier run and gives the reason when an answer is missing. After that, read the title of the **Claude Approvals** check.

**Reason: a run reached its budget.** Two remedies exist. You can split the pull request. You can also raise the `time` or the `cost` setting, provided that the value is still under its maximum.

**Reason: a run had more to read than one run can handle.** A large diff is one example of this. Try a smaller pull request.

**Title: a run limit was reached.** The check may read **A classifier reached its run limit**, or it may use your classifier's name, as in **repo/change_risk reached its run limit**. To try again, either push a change to the diff or post this comment:

```
@claude approvals rerun
```

**Warning.** A rerun can discard the result of every classifier on the pull request, and that includes results that were passing. Look at **Classifier results** before posting the comment so that you know which answers could be lost. On a pull request from a fork, read the change first and add the latest commit's full SHA to the rerun comment.